To find out what a person can do in Claude Enterprise, an administrator reviews the roles on that person's groups. Permissions are bundled into roles, roles attach to groups (named sets of members), and a single edit to a role reaches the whole group simultaneously, with no individual configuration involved. This arrangement of members, groups and roles is called role-based access control, or RBAC.